**Where CLAUDE.local.md falls in the load order**

`CLAUDE.local.md` is the Claude Code file for private per-project preferences, which you add to `.gitignore` so it isn't committed. When a directory contains both this file and a `CLAUDE.md`, Claude Code appends `CLAUDE.local.md` after `CLAUDE.md`. Your personal notes are therefore the last thing Claude reads at that directory level. The ordering applies within each directory that holds the two files.